A security director at a logistics company wants protection against coordinated misuse of the company's Claude access, but she does not want to give up an arrangement in which no vendor keeps the company's data. She assumes that she must choose one or the other.

Enterprise Frontier Safeguards (EFS) is Anthropic's answer to that choice. On November 23, 2026, Anthropic announced that EFS was in public beta. It detects sophisticated misuse while remaining compatible with zero data retention (ZDR), which means that neither Anthropic nor any cloud provider retains enterprises' data. The two goals fit together because the customer stores the inputs and outputs on its own infrastructure, and Anthropic's automated safety monitoring system analyzes the data there.